A missing or invalid setting stops Claude Code's self-hosted Agent Proxy at startup, and so does a log file or hooks folder that the proxy can't use. The error tells you which variable is at fault but not what it contained, as in `invalid setting: SELF_HOSTED_AGENT_PROXY_CA_FILE: required`. In all of these cases, the command `claude self-hosted-agent-proxy run` exits with status 2.